Does the thinking in recent turns survive when older turns are summarized on the Claude API? On Claude models with preserved thinking it can, though only under certain conditions. A developer has to consider them when two things are true: thinking blocks are sent back, and the application either retains recent turns or runs the summary request in the background. The kind of compaction that allows this is compaction on demand, in beta.